**Is there a separate RBAC manifest for the gateway in the claude-cookbooks Agent SDK Kubernetes example? I expected one per resource type.**

There isn't. `gateway.yaml` bundles four things for the gateway: its ServiceAccount, its RBAC (role-based access control), its Deployment and its Service. The gateway is the FastAPI service that creates and deletes agent pods through the Kubernetes API.

The `manifests/` directory has five files in total: `namespace.yaml`, `redis.yaml`, `egress-proxy.yaml`, `gateway.yaml` and `network-policy.yaml`. When deploying to your own cluster, the README applies them all in a loop, substituting your image registry, held in `$REG`:

```bash
for f in manifests/*.yaml; do
  sed "s|REGISTRY_URL|$REG|g" "$f" | kubectl apply -f -
done
```